**How non-default `temperature` or `top_p` affects the text watermark**

`temperature` and `top_p` can influence whether generated text carries the text watermark when Claude is called through the OpenAI SDK compatibility layer. If either parameter is set to something other than the Claude API's default, the output might lack the watermark. Whether that happens depends on the model. Omitting both parameters is the guidance for any application that relies on the watermark.